An agent that tidies a company's deployment scripts stops partway through and seems to hang. The Rust service behind it only prints text from its Claude Managed Agents session and ignores tool events. Under the `auto` permission policy a tool call can pause for approval. The stream shows this as an `AgentToolUse` or `AgentMcpToolUse` event whose `evaluated_permission` is `Some(Permission::Ask)`.

With the Rust SDK's beta methods, the client answers by sending `user_tool_confirmation` with the call's ID and `Allow` or `Deny`. In this match arm, `send` is your closure around `events.send`:

```rust
// Event = BetaManagedAgentsStreamSessionEvents
// Permission = BetaManagedAgentsAgentEvaluatedPermission
// Decision = BetaManagedAgentsUserToolConfirmationResult
// UserEvent = BetaManagedAgentsEventParams
Event::AgentToolUse(call) if call.evaluated_permission == Some(Permission::Ask) => {
    let decision = if approve(&call.name, &call.input) { Decision::Allow } else { Decision::Deny };
    send(UserEvent::user_tool_confirmation(&call.id, decision)).await?;
}
```

You write `approve`, which asks a person or applies your own rule. When nobody is watching the run, deny, and never allow every paused call.